**Most users sort option**

**Most users** is one of the **Sort** options on the **Inventory** tab of **Plugins & skills**, or on the **Plugins** page, in Claude's **Organization settings**. Choosing it puts the most-used plugins and skills first in the list. It is available to Team and Enterprise organizations, alongside the **Users (30d)** column, which shows how many distinct people used each item in the last 30 days.